Trainee sales reps practise calls against a simulated customer, and their coach can make that customer more sceptical partway through. The engineer behind the simulator wants a shortlist of Claude models able to take the coach's change without rewriting the opening prompt.

The matching Claude API feature is the mid-conversation system message: a `{"role": "system", "content": "..."}` entry appended to `messages[]`, sent with no beta header. By family, these models support it:

- Claude Opus 4.8, 5, 5.5 and 5.6
- Claude Fable 5, 5.1 and 5.2
- Claude Mythos 5, 5.1 and 5.2
- Claude Sonnet 5.5 and 5.6
- Claude Haiku 5.5

Claude Sonnet 5 is not among them and takes operator instructions through top-level `system`. A listed model is only half the check, because support also depends on the platform that serves it. The engineer decides from the model ID and the platform together.